An operations lead wants Claude to reconcile vendor orders, but he isn't sure whether the channel he has open can reach the order system or the shared files the job depends on.

With Claude Tag, the time to settle this is before sending the task. He can ask Claude directly in that channel:

```
@Claude what can you access from this channel?
```

He then compares the answer against the tools, files and threads the reconciliation needs. If something is missing, he has two options. He can move the task to another channel that already has that access, or he can ask his admin to connect the tool. Once the inputs are reachable, he writes the request itself.